An unpriced vendor MSA (master services agreement) can still reach an approver by one of three routes. It can go to the higher approver regardless of price, the conservative choice. It can be routed on the user's word that the deal falls above or below the escalation threshold, with the memo noting that no ACV (annual contract value) was in hand. Or, preferably, the Order Form figure can be pasted in for both routing and the memo. Claude is instructed to present these choices by the vendor-agreement-review skill of the commercial-legal plugin in anthropics/claude-for-legal.